**`[runner:fatal]` and `error:` lines on a Claude Code self-hosted runner**

The last `[runner:fatal]` or `error:` line in a runner's output says why the runner stopped. Runners are the processes that serve Claude Code cloud sessions inside your network in a self-hosted environment, a public beta on Team and Enterprise plans. After several exits in a row right after startup, stop restarting and read that line first. Three more checks belong with it: what the service's environment can reach, the environment secret, and the environment's Activity tab. The runner's doctor subcommand gives guided diagnosis on the host.